Finding no API on a mid-market plant's software is expected rather than a dead end, because much of that software is ten years old, hosted on-prem and backed only by a SQL database. Tier 4 and Tier 7 of the access ladder exist to cover these systems. The ERPs JobBoss, E2 and Global Shop illustrate the pattern: they usually run on on-prem SQL, an export is frequently the practical route, and their rating is "4 or 7." The Claude for Manufacturing `custom-connector` skill records this view in `known-systems.md`.